# Decision guide: which field should a Claude Code PostToolUse hook return?

After a tool completes, a `PostToolUse` hook in Claude Code can respond in several ways. Pick by asking who should read the response and whether the original output should survive.

| Goal | Return |
| :- | :- |
| Flag a problem to Claude with an explanation | `decision: "block"` plus `reason` |
| Give Claude extra information | `additionalContext` |
| Change what Claude sees as the result | `updatedToolOutput` |
| Inform the auto mode classifier | `classifierContext` |

**Objecting to a result.** `"block"` places your `reason` next to the tool result. It hides nothing: Claude still sees the original output.

**Adding background.** `additionalContext` is a string that joins Claude's context alongside the result.

**Substituting the result.** `updatedToolOutput` replaces the output before it reaches Claude, and the value must match the tool's output shape. `updatedMCPToolOutput` handles MCP tools only, so prefer `updatedToolOutput`, which works for built-in tools too. In a Cowork cloud session both fields are ignored for some tools, such as `AskUserQuestion` and `ExitPlanMode`, and Claude reads the original result.

**Addressing the classifier.** `classifierContext` requires Claude Code v2.1.236 or later. Its short note goes to the auto mode classifier rather than to Claude, for the classifier's review of later actions:

```json
{
  "hookSpecificOutput": {
    "hookEventName": "PostToolUse",
    "classifierContext": "This query ran against the staging database, not production."
  }
}
```

The classifier reads the note as information from the application hosting the session. Never paste untrusted tool output or third-party text into it. Limit it to a brief assertion about this one call, not unrelated messages or a stream of events.